A graduate student in an immunology lab has inherited single-cell RNA sequencing (scRNA-seq) files from two earlier projects. She wants written guidance on merging them without the difference between experiments dominating the result.

Anthropic's GitHub repository anthropics/knowledge-work-plugins contains the bio-research plugin, which can be used with Cowork or installed directly in Claude Code. The plugin includes a scvi-tools skill, and that skill's reference file `scrna_integration.md` addresses her task. Its path is `bio-research/skills/scvi-tools/references/scrna_integration.md`.

The file covers batch correction and dataset integration with two models. scVI is unsupervised, so it runs without cell type labels. scANVI is semi-supervised and makes use of cell type labels. Each model has its own step-by-step Python workflow in the file, starting from data preparation, so she can follow the one that fits how well her cells are annotated.